**New proxy accepts connections, but reading a session through it returns an error status. OK to start the dispatcher and debug live? Self-hosted Claude Managed Agents on Kubernetes, coming from 0.16.0.**

Don't start it. When you change the proxy or address of the Kubernetes dispatcher, the check that lets you continue is reading a session through the new proxy or address and getting `200` back. Any other result means you fix the proxy and try the read again.

The dispatcher, which manages sandboxes, remains stopped throughout this test, while your servers stay up to answer it. A dispatcher whose proxy or `ANTHROPIC_BASE_URL` changes while it runs can delete sessions' files. After the `200`, add any dispatcher settings to both releases' sandbox values files, apply them, and then start the dispatcher.